For a recruiting campaign, Leila pictures a lifelike clip: a smiling employee strolling through a sunlit office and talking to the camera. She has heard that her company's Claude Team plan can make animations and hopes it can spare her a film shoot.

Claude Motion, in beta on Team and Enterprise plans, won't produce that clip. It doesn't use a video generation model, so realistic footage and realistic people are outside what it creates. Claude builds each animation as code that moves text, charts, shapes and images.

Leila can still use Claude Motion for a different kind of piece. She could attach office photos and hiring data, then ask for a short animated explainer of the roles on offer, saying who will watch it, where it will play and roughly how long it should run.